An engineering manager tracks Claude Code spending on a dashboard fed by OpenTelemetry, the telemetry export standard. His team installs several third-party plugins, and he had been guessing which of them drove token use by asking people what they ran that week.

The telemetry can answer that directly. Claude Code 2.1.348 (December 15, 2026) changed OpenTelemetry cost, token and API request data to name third-party plugins and their skills. This holds when the user is signed in to Claude.

For signed-in teammates on that version or later, the names appear in the exported data, so he can break down the dashboard by them. If he prefers the export without those names, he sets this environment variable:

```
OTEL_LOG_TOOL_DETAILS=0
```

That setting keeps the plugin and skill names out.